**The response names a different model than I asked for**

*Odd one! I sent `"model": "claude-fable-5-2"` and the JSON that came back says `claude-opus-4-8`. Bug? I always thought that field just echoed my request.*

If your Messages API call included the beta parameter `"fallbacks": [{"model": "claude-opus-4-8"}]`, this is expected. The response's top-level `model` field reports which model produced the message. When Claude Fable 5.2's safety classifiers decline and the API re-runs the request on the fallback, the field holds the fallback's name. Read it from the body:

```bash
echo "$response" | jq -r '.model'
```

Store that value in place of the model you requested. Check `stop_reason` alongside it, because a final `"refusal"` means that every model in the chain declined.